Memory versions in Claude Managed Agents memory stores (public beta) are snapshots that cannot be altered, one for every mutation of a memory. A memory is one text file in the store, and each version is scoped to the memory it records. Version IDs look like `memver_...`. The kind of mutation is stated in `operation`: `created` when the memory was first written, `modified` when it was changed, and `deleted` when it was removed.